MCP server wrapping, in which a Claude Managed Agents (beta) self-hosted sandbox worker serves a server's tools as custom tools, is meant only for servers you operate or trust. Three parts of each wrapped tool enter the model's context: its name, its description, and its results. All three are untrusted input and can influence what the agent does with its other tools, including `bash` on the worker host. Declare only the tools you intend the agent to use.